**Writing a parser for Managed Agents session responses. What variants can show up in `agent.skills` and `agent.tools`?**

Two for skills and three for tools. The `agent` in the session object returned by the beta `POST /v1/sessions` endpoint is the resolved definition, a snapshot taken when the session was created.

Each entry in `skills` is either a `BetaManagedAgentsAnthropicSkill`, a skill managed by Anthropic, or a `BetaManagedAgentsCustomSkill`, one that a user created. Each entry in `tools` is a `BetaManagedAgentsAgentToolset20260401`, a `BetaManagedAgentsMCPToolset` or a `BetaManagedAgentsCustomTool`. Thread agent definitions nested in the multiagent configuration, such as those in `predefined_agents`, use the same unions for their `skills` and `tools`, so one set of handlers can cover both places.